A language-tutoring app shows a spinner until Claude has finished its whole reply, and learners assume that the app has frozen. The developer has considered splitting each lesson into several tiny requests so that something appears sooner.

Streaming in the Claude Messages API solves this within one request. When you create a Message, set the following field in the request:

```json
"stream": true
```

The API then sends the response incrementally as server-sent events (SSE), a series of named events that each carry JSON data. The stream delivers deltas, which are small updates to the response, for text, tool use, and thinking. The tutoring app can display each piece of text as it comes in, so learners begin reading before the reply is complete.